**Pinegap's governance and management tools**

The Pinegap plugin for Claude, an AI-powered equity research platform, includes five tools named for governance and management topics. They are `proxy-review`, `proxy-voting`, `red-flag-governance`, `executive-bios` and `management-compensation-drivers`. All five sit within the list of 18 tools on Pinegap's Claude marketplace page, which shows tool names without describing what each one does.